When a Python Agent SDK program cannot locate the Claude Code CLI, try a forced reinstall of the `claude-agent-sdk` package with the command below. The exception that signals this situation is `CLINotFoundError`. An application can catch it around its `query()` loop and print the reinstall command, so the person running the program knows what to try.

```bash
pip install --force-reinstall claude-agent-sdk
```